`EACCES` during the npm 12 fix for Claude Code is the signal to switch to the native installer. The error can come from either of two steps: updating npm to 12.1 or later, or reinstalling with `npm install -g @anthropic-ai/claude-code@latest`. Don't rerun the failed command with `sudo`. When Claude Code updates itself it runs npm without `sudo`, so automatic updates would fail in the same way.